**I've evaluated plenty of NLP systems with one objective score. Any reason legal summaries from Claude would be different?**

There is, and it's a pitfall to plan for. Evaluating summary quality is notoriously challenging. Unlike many other natural language processing (NLP) tasks, summarization often lacks clear-cut, objective metrics. The assessment can be highly subjective, because different readers value different aspects of a summary. One reader may care most about brevity and another about exact terminology.

A practical response is to establish success criteria before you build. For Claude's legal summaries, criteria to consider are factual correctness, legal precision, conciseness, consistency, readability, and bias and fairness.